# Design note: when an MCP server needs state for elicitation

*Scope: Model Context Protocol (MCP) specification 2026-07-28.*

## Baseline

Elicitation lets a server request input from a user by way of the client. It runs on the multi round-trip requests mechanism: the server answers with an `InputRequiredResult`, and the client retries the original request carrying the user's response. With that mechanism, elicitation alone does not require a server to hold state about users.

## Where state enters

URL mode elicitation, introduced in `2025-11-25` and open to change in future revisions, sends the user to an external URL. Two of its uses involve storage.

- **Third-party OAuth tokens.** When a server obtains such tokens through URL mode elicitation, it is the party responsible for storing and managing them. Statelessness is therefore ruled out for that server.
- **Secrets entered on a web page.** In the non-normative example pattern, the user visits a secure HTTPS page on a trusted domain and enters credentials straight into a branded form. The server keeps those credentials securely, tied to the user's identity, and draws on them when later MCP requests need API access.

## Rules once anything is stored

1. Stored state MUST be securely associated with individual users, in line with MCP's security best practices.
2. The storage MUST be protected against unauthorized access.
3. On a remote MCP server, the user's identity MUST be derived, when possible, from credentials acquired through MCP authorization, the OAuth flow between the client and the server. The `sub` claim is one example.

## Consequence

A server that only asks for a username in a form can stay stateless. A remote server that connects users to third-party services needs protected, per-user storage.